One flagged message from a music-lesson scheduling bot has returned 404 all week, while its neighbors open normally. The bot runs on Claude Platform, and the developer wants a short list of suspects to rule out.

On Claude Platform, the possible causes of a lasting 404 on a Safety Cases API message read (a request to read a flagged message) include these four:

- The message has expired, or it is no longer flagged.
- None of your Safety Cases lists the message.
- You sent the message with a user profile, and your credential can't read such messages.
- The `anthropic-user-profile-id` header doesn't match the message.

The developer confirms that a Safety Case lists the message, then notices that her script hard-codes one value for `anthropic-user-profile-id`. She checks whether that value matches this message and retries with the matching one.